Suppose a key that holds only `read:compliance_activities` is used to read chats from the Claude Compliance API. The call returns a 403 `permission_error`, and so would reads of messages, files, artifacts, projects, sessions, organization users, user preferences or group members. The message's `Needed one of:` list names the two scopes that satisfy these endpoints: `read:org_audit`, which covers every read endpoint, and `read:compliance_user_data`.